A data analyst at a retail chain uses a Claude agent to find the stores with the lowest weekly sales. The agent calls a sales tool once per store, and every store's figures land in the conversation, although she only cares about the bottom few.

Programmatic tool calling fits her agent. With this feature, Claude writes code that calls the agent's tools, and only the code's final result reaches Claude. The individual results that Claude never needed to read stay out of the requests.

It suits agents that call tools many times when a simple rule could decide which results to keep. "Keep the stores with the lowest sales" is such a rule, since it can be written before any figure comes back. The feature is a weaker fit when Claude has to read each result to decide its next step.